# Where to look for a refusal: a guide by call in the Claude Code mods API

A Claude Code mod acts through the mods API, `$`. Once the user stops a running turn, calls that start new work are refused until the user's next input, and each call reports the refusal in its own way. Below, `<reason>` is `the session was stopped and nobody has sent input since` after an interruption; `claude -p` runs and Agent SDK sessions can give other reasons. Except for `$.prompt.submit` and `$.command.run`, the behavior requires Claude Code v2.1.304 or later.

**Submitting a prompt? Read `drop`.** `$.prompt.submit` resolves with `{ drop: '<reason>' }`, and no prompt is queued.

**Running a command? Catch the error.** `$.command.run` rejects, and the message ends with `<reason>`. Test that message for the string.

**Spawning a subagent? Read `deny`.** `$.agent.spawn` resolves with `{ deny: '<reason>' }`, and no subagent starts.

**Starting background work through a tool? Read `deny` as well.** `$.tool.call` of Bash with `run_in_background: true`, Monitor, or CronCreate resolves with `{ deny: '<tool> was not run: it starts background work, a schedule or a goal, and <reason>' }`, where `<tool>` names the tool.

**Messaging an agent? Read `isDelivered` and `reason`.** The outcome of `$.session.send` depends on the recipient:

| Recipient | Outcome |
| :- | :- |
| Subagent still running | Receives the message |
| Finished subagent with id `<id>` | `{ isDelivered: false, reason: 'Agent "<id>" was not resumed: <reason>.' }` |
| Agent team teammate named `<name>` | `{ isDelivered: false, reason: 'Teammate "<name>" was not messaged: <reason>.' }` |

**Deciding whether to retry.** Save the call's arguments when the result or error contains the stopped-session reason above. Save them also for `was removed from the queue before it ran`, which means a prompt or command was dropped from the queue without running, for example because the user stopped the turn.